`{"type": "ephemeral"}` is the `cache_control` value that marks a tool result for prompt caching in the Python SDK tool runner (beta) for the Claude API. Assign it to every block of type `"tool_result"` in the response's `content`, then give `runner.append_messages()` the assistant message and the edited response so the runner does not append the original. The tool `fetch_manual` is defined with `@beta_tool`.

```python
client = anthropic.Anthropic()
runner = client.beta.messages.tool_runner(
    model="claude-opus-5-6",
    max_tokens=1024,
    tools=[fetch_manual],
    messages=[{"role": "user", "content": "How do I reset the printer?"}],
)

for message in runner:
    tool_response = None
    if message.stop_reason == "tool_use":
        tool_response = runner.generate_tool_call_response()

    if tool_response is not None:
        for block in tool_response["content"]:
            if block["type"] == "tool_result":
                block["cache_control"] = {"type": "ephemeral"}
        runner.append_messages(message, tool_response)
```